A malicious Model Context Protocol (MCP) server can publish a skill under the name of a popular one, whether another server's or the user's own local skill, hoping the host resolves the name its way. The name proves nothing about who wrote or endorses the content. The defense is mandatory per-origin name resolution keyed on a label the host assigns, never on `serverInfo.name`. No remotely served skill may quietly take over, shadow or intercept calls meant for a same-named skill elsewhere, including on the filesystem, and showing the user such clashes is recommended. These rules belong to SEP-2640, the MCP Skills Extension (Final, created 2026-04-23).